A tech lead at a logistics company wants to know which specialized helpers are worth setting up in Claude Code, and whether a fixed menu exists. The claude-automation-recommender skill, in Anthropic's claude-code-setup plugin, keeps a subagent templates reference with eight subagents, meaning specialized Claude instances that run in parallel. They fall into three groups:

- Code Review Agents: code-reviewer, security-reviewer, test-writer
- Specialized Agents: api-documenter, performance-analyzer, ui-reviewer
- Utility Agents: dependency-updater, migration-helper

The list is not a closed menu. The reference notes that these eight are common patterns, and it advises designing custom subagents around the specific review and analysis needs of the codebase. If the company's route-planning code needs a check that none of the eight covers, the lead can design a subagent for it.